Before an OpenCV frame in BGR order goes into a Zoom meeting as raw video on Windows, it is converted to YUV420 (I420). Two lines of C++ handle this in the "Send Raw Data (Virtual Camera & Microphone)" guide for the Zoom Meeting SDK, part of the Zoom plugin in anthropics/knowledge-work-plugins. The source image is `bgrFrame`, the result lands in `yuv`, and the call is `cv::cvtColor` with the code `cv::COLOR_BGR2YUV_I420`:

```cpp
cv::Mat yuv;
cv::cvtColor(bgrFrame, yuv, cv::COLOR_BGR2YUV_I420);
```